Only the final answer should come out of the speaker on a voice-controlled sailing companion, while the reasoning behind it goes to a log that the skipper can read later. The Rust developer was planning to ask for a delimiter and split a string on it.

No splitting is required. When a Claude API request to Claude Opus 5.6 enables extended thinking, for example with `ThinkingConfigAdaptive::new().display(ThinkingDisplayMode::Summarized)`, the beta Rust SDK returns reasoning and answer as different entries in `message.content`. A `ContentBlock::Thinking(block)` keeps its text in `block.thinking`, and a `ContentBlock::Text(block)` keeps the answer in `block.text`:

```rust
use anthropic::types::messages::ContentBlock;

for block in &message.content {
    match block {
        ContentBlock::Thinking(block) => eprintln!("Log: {}", block.thinking),
        ContentBlock::Text(block) => println!("Speak: {}", block.text),
        _ => {}
    }
}
```

The `_ => {}` arm is always required, because the API can add variants.